**Does clearing an attestation get rid of the refused-save messages?**

That depends on which message the Security posture page in claude.ai gave you. If it said the attestation has a comment the page no longer shows for your organization, clearing does end the refusal. The price is that the hidden comment is deleted with no way to undo it, and an attestation still in effect ends. Talk to your Anthropic account team before clearing.

If it said "This attestation may have a comment that couldn't be loaded," clearing might not help at all. That message can remain on every attestation afterward, and any comment on the cleared attestation is permanently gone. For that message, reload the page and do not clear.